At a publishing house, a help desk technician gets a ticket from an editor. Her colleague can have Claude send manuscripts to a company server and save what comes back, but she cannot. The editor's computer has not been updated in some time, so the technician wants to know which release she needs.

File transfers with managed Model Context Protocol (MCP) servers in Claude Desktop on third-party (3P) are available in Claude Desktop version 19.28495.1 and later. If the editor's version is earlier than 19.28495.1, she needs to update.

The version is one condition among several. Sending requires `mcpFileUploadsEnabled` and saving requires `mcpFileDownloadsEnabled`, and each is off by default. The transfers reach the http servers in `managedMcpServers`, and they are not available in SSH or WSL sessions. The technician checks the version number first, then the settings and the type of session.